**Check for updates on releases.claude.com** is a Claude for Government setting that makes Claude Desktop look for updates on `releases.claude.com` instead of `api.anthropic.com`. It is off by default and applies to Claude Desktop 1.26832.0 or later; earlier versions ignore it. An agency whose network blocks `api.anthropic.com` and that leaves automatic updates on should turn it on, then allow `releases.claude.com` for the check and `downloads.claude.ai` for new versions.